**Cost briefing: three spending-related changes in Claude Code 2.1.354**

Teams that track what Claude Code costs have three items to check in version 2.1.354. One raises a price without always announcing it, one adds a cap, and one adds a warning.

The price change concerns fast mode on Google Cloud's Agent Platform. A setting passed through `--settings` used to have no effect there, because Opus 5.5 ignored it:

```json
"fastMode": true
```

After the update, the same line runs Opus 5.6 fast at double the price in the `global`, `us` and `eu` regions. Runs started with `-p` give no notice, so existing settings that contain this line deserve a look before updating. In the terminal on the same platform, the `/fast` command was changed to switch to Opus 5.6 where it can run fast.

The cap belongs to Code Review. Its admin settings gained optional monthly spend limits per repository. An admin can set a default that applies to each repository, or a limit for just one of them. The stated purpose is to keep a busy repository from using up the budget.

The warning appears in VS Code. When `DISABLE_PROMPT_CACHING`, or a per-model variable such as `DISABLE_PROMPT_CACHING_OPUS`, turns prompt caching off, Claude Code shows a warning that the user can dismiss. The same release gave VS Code's new look optional system notifications for times when Claude needs the user while they're in another window; `claudeCode.systemNotifications` turns them on.